**My manager wants a short written rationale for which Claude model we deploy. Does Anthropic give criteria I could use as headings, so I'm not making them up?**

Use capability, speed and cost. Those are the three criteria by which the Claude Platform guide "Choosing the right model" (platform.claude.com/docs/en/about-claude/models/choosing-a-model) evaluates models across the Claude model family. Under the cost heading, Anthropic's advice for anyone choosing or switching models is to compare cost per completed task rather than cost per token. If your workload is high-volume and its outputs can be checked, Anthropic suggests trying Claude Haiku 5.5 first, which gives your comparison a starting candidate to rate on all three criteria.